A reasoning panel that stays blank while streaming from Claude Mythos Preview or a Claude 4.7 or later model is showing default behavior of the Messages API. On those models the `thinking_delta` events contain no text unless the thinking display setting is changed, because it defaults to `"omitted"`. Filling the panel with a summary of Claude's reasoning, delivered during thinking or after the reasoning ends according to the model, takes the value `"summarized"`.